### Three things a tool reply must say

Once a custom tool has finished in your Python client, a Claude Managed Agents session needs to know what kind of message is arriving, which call it answers, and what the tool produced. The output travels as a list of blocks under `content`. The ID of the originating `agent.custom_tool_use` event goes under `custom_tool_use_id`. The kind of message is set in `type`, and its value names the event: `"user.custom_tool_result"`.

```python
reply = {
    "content": [{"type": "text", "text": "Order shipped on Monday."}],
    "custom_tool_use_id": event.id,  # e.g. "sevt_abc123"
    "type": "user.custom_tool_result",
}
```